A backend developer is about to run an automated reviewer on his everyday laptop, where a database password sits in a config file in his home directory. He assumes that the sandbox hides it.

The README of the pull request review crew in anthropics/claude-quickstarts warns otherwise. The crew of Claude agents does run every agent command and every test inside `bubblewrap`, with no network and no key. Commands can still read files that the user can read, however, and his config file is one of those.

The README's instruction is to run the crew on a machine or CI runner with no secrets in files. For this developer, that means choosing a different machine or a CI runner without such files, or getting the secrets out of the laptop's files before he starts `pipeline.py`.